Which model wrote this answer, and why did the first one decline? An operator of a medieval history tutoring site asks this while building a log viewer. The site requests `claude-sonnet-5-6` on the Claude API and lists backup models for refusals.

The site uses server-side fallback, the beta feature (`server-side-fallback-2026-07-01`) that retries a refused request on another model, and the response carries both answers. Read `usage.iterations` for the sequence: it lists each model that ran, in order. Read the `fallback` blocks for the reasons: they give the category of each refusal. The log viewer should record both.

One case looks different. When sticky routing sends a turn straight to the fallback model, no model declined and the response has no `fallback` block. Identify such a turn by its `fallback_message` entry.